**Why does the JSON template in the Claude moderation prompt have `{{` and `}}`? It looks like a typo.**

It's deliberate. Anthropic's example moderation prompts are Python f-strings, where single braces insert variables, so the literal braces of the JSON response template are doubled. An abridged version:

```python
unsafe_category_str = "\n".join(unsafe_categories)

assessment_prompt = f"""
Message:
<message>{message}</message>

Unsafe Categories:
<categories>
{unsafe_category_str}
</categories>

Respond with ONLY a JSON object, using the format below:
{{
"violation": <Boolean field denoting whether the message should be moderated>,
"categories": [Comma-separated list of violated categories],
"explanation": [Optional. Only include if there is a violation.]
}}
Do not include markdown formatting or code fences in your response."""
```

Single braces appear around `{message}`, which lands inside `<message>` tags, and around `{unsafe_category_str}`, the newline-joined category list placed between `<categories>` tags. Python turns each doubled brace into a single one in the text that Claude receives.